Retention policy removal and hard delete both end access to content in Anthropic's Compliance API. Content that the organization's retention policy has removed is not included in what the API returns. Content hard-deleted through the Compliance API, by a caller of a `DELETE` endpoint, is also unavailable; the deletion is permanent and has no recovery window. Anything that needs to be kept must be exported before either event.